**Do I still need `apiKey: null` when switching to a token in TypeScript?**

*Our v0 code has it beside `authToken` in `withOptions`.*

You can drop it. In `@anthropic-ai/sdk` v1, a credential given to `withOptions` replaces that of the client you copy, so `client.withOptions({ authToken })` is enough.

The rule behind this is one credential per client: `apiKey`, `authToken`, `credentials`, `config`, or `profile`. Supplying two or more in `new Anthropic()`, or in one `withOptions()` call, throws a `TypeError`; `null` and `undefined` aren't counted. Look for old constructors too, because v0 accepted this pair, sent the API key and ignored `credentials`:

```typescript
// v1: throws a TypeError
const client = new Anthropic({ apiKey, credentials });
```

Use `new Anthropic({ credentials })` to authenticate with `credentials`.